**Terminal value above 70% of enterprise value**

Projections may not be long enough when terminal value, the value a discounted cash flow model assigns to the period beyond its forecast, exceeds 70% of total enterprise value. The level to test against is a terminal value under 60-70% of the total. Both figures belong to the Terminal Value Check, which the initiating-coverage skill of Anthropic's anthropics/financial-services repository lists among the sanity checks always performed in its Task 3 valuation workflow.